A ski resort's snow-report writer refreshes its Claude API credential on a hard-coded timer, because the developer guessed how long each one lasts. He also guessed which header to put it in.

Both answers arrive in the exchange reply. Workload Identity Federation's `POST /v1/oauth/token` endpoint returns a standard OAuth 2.0 token response (RFC 6749 §5.1) with four fields:

- `access_token` is a string holding the short-lived Anthropic token, prefixed `sk-ant-oat01-...`.
- `token_type` is a string and is always `Bearer`.
- `expires_in` is an integer giving the seconds until the token expires.
- `scope` is a string naming the OAuth scope granted by the matched federation rule.

The developer can replace his fixed timer with a refresh based on `expires_in`, and send the token on Claude API requests like this:

```
Authorization: Bearer <token>
```